Inside your organization's folder of the bucket, `safeguards-data/slab/` receives new Sealed Safety Data objects from a workspace that uses Enterprise Frontier Safeguards (EFS) with your bucket. This applies to the EFS beta on Claude Models on Google Cloud (Anthropic managed), where the bucket is in Google Cloud Storage. During the setup check, look under this path after sending test requests. Objects found there don't show that Transcripts or Safety Cases arrive, and they don't confirm a new workspace's change if another workspace already sends data to the same bucket.